**Tool changes made too late in a Ruby tool runner run**

A run of the Anthropic Ruby SDK's beta tool runner (`client.beta.messages.tool_runner`) can finish while a tool addition or removal is pending, and in that case the change does not reach the API. A compaction after the final turn, scheduled with `#compact_before_next_turn` (`compact-2026-09-04` beta) to summarize the conversation, does not carry it either. The rule covers waiting changes from both `#add_tools` and `#remove_tools`, the methods that use the `inline-tools-2026-09-15` beta.